Data, the data analysis plugin in the Claude plugin marketplace, does not require a data warehouse connection. When no warehouse such as Snowflake, Databricks or BigQuery is connected, the user supplies the data by hand. The plugin's listing gives two ways to do so: paste the results of a SQL query, or upload CSV or Excel files for analysis.